**On (including drafts)** is the value of a repository's **Steward** option that lets Claude's PR Steward start by itself on draft pull requests from a bot listed in `.claude/skills/steward/SKILL.md`. With plain **On**, PR Steward doesn't start by itself on such a draft. In that case, mark the draft ready for review, and if its checks have already failed, also comment `@claude steward`.